**Guessing at a setting for a trip planner**

Two developers of a travel itinerary service disagree. One thinks Claude should work as hard as possible on every plan, and the other worries about slow replies and heavy token use. Neither has any numbers, so the argument repeats each week.

The setting in question on Claude Platform is effort, which comes in several levels. The levels can be compared by measurement: send one prompt at every effort level, then compare the tokens used and the time taken. Tokens are the units in which text is counted. The team could pick a typical request, such as a three-day Lisbon itinerary, and record both figures for each level. Because the prompt stays the same across runs, the results line up side by side.

Anthropic's example "Comparing effort levels" demonstrates the method: https://platform.claude.com/docs/en/build-with-claude/thinking/examples/comparing-effort-levels.